**Q: My Zoom RTMS code works for meetings. For webinars I assume I just read `webinar_uuid` from the payload instead?**

No. Webinar payloads use `meeting_uuid`, not `webinar_uuid`, a point that the RTMS webhooks reference of the Zoom plugin (in Anthropic's knowledge-work-plugins repository) flags as important. The event name does change: Zoom sends `webinar.rtms_started` when the RTMS stream is ready for a webinar. Its `object` holds `meeting_id`, `meeting_uuid`, `host_id`, `rtms_stream_id`, `server_urls` and `signature`, the same fields as in `meeting.rtms_started`.

The signature and the connection flow are also identical to those for meetings, so a webinar stream is signed with `meeting_uuid` just as a meeting stream is.